**Q: Where do I go to manage @Claude identity profiles?**

They are managed in the admin settings on claude.ai. The path given by the `config-guide` skill of the `claude-tag-troubleshoot` plugin is claude.ai → admin settings → **Claude in Slack** → **Profiles**.

An identity profile is a named, reusable bundle of policy for @Claude, the agent that responds when you tag `@Claude` in a connected chat surface. A profile can hold network rules, credentials, GitHub repository permissions, plugins and an optional instructions addendum.